**Usage credits and skipped scheduled task runs**

Usage credits can affect whether a Claude Code Desktop scheduled task runs. When the model selected for the task requires usage credits on your plan, Desktop can skip the task's runs, and this includes a run started with **Run now**. The task's detail page offers two ways to get it going again: switch the model, or choose to continue with usage credits.